An SDK major version, in the Anthropic C# SDK, does a second job besides labeling a release line: it determines the Claude API version. Requests made through a given major version use the API version that was current at the time that major version was released. Upgrading to a new major version of the `Anthropic` package is how an application reaches a new API version. Version 13.0.0 is a concrete case, as the first to use `2026-10-21`.